During an on-call shift, Leila gets a ticket saying that a customer's program standing shows as empty in an internal tool. The customer wants to know whether they were dropped.

The tool reads the `BetaUserProfilePrograms` object from the beta User Profiles API of the Claude API. A program there is a set of capabilities or exemptions that Anthropic approves for the entity a user profile represents. A program reads `null` in three cases: the profile has no status in it, the caller's organization is not entitled to read programs, or the response does not report that program.

Retrieving the profile reports every program, so Leila can rule out the third case with one call:

```
GET /v1/user_profiles/{user_profile_id}
```

If the program still reads `null`, either the profile has no status in it or her organization is not entitled to read programs.